Anyone planning an integration with Zoom MCP (Model Context Protocol) should not assume that a dedicated endpoint is generated for each customer. The endpoint model is instead shared by instance or cluster. This caution appears in the Zoom plugin in Anthropic's knowledge-work-plugins GitHub repository, in the guide titled "APIs vs MCP Routing".